To find which OAuth scope a Zoom Team Chat endpoint lists, it helps to know the naming pattern: the prefix `team_chat`, then an action (read, write, update or delete), then a resource. `team_chat:write:user_message` is one example, and like many others it also comes with an `:admin` suffix. The endpoint-by-endpoint mapping is collected in the Zoom plugin for Claude, found under `partner-built/zoom-plugin` in the `anthropics/knowledge-work-plugins` repository on GitHub. The file that holds it is `skills/oauth/references/granular-scopes.md`.